RingCentral Phone is a plugin listed in the plugins section of the Claude marketplace, at claude.com/marketplace/plugins/ringcentral-phone. Its tagline is "Calls, SMS, and voicemail". The listing describes it as a way for users to manage their personal RingCentral communications directly from Claude, and the page carries an "Add to Claude" button.